To rotate the key material that protects an Anthropic Workspace under a customer-managed encryption key (CMEK), rotate the underlying key on the cloud KMS (key management service). Swapping in a different key is not an option, because a key attached to a Workspace can be neither detached nor replaced. The field that records the attachment, `external_key_id`, is write-once and keeps its value through rotation, as described in the Anthropic Terraform provider's documentation of `anthropic_workspaces`.